An engineer who maintains an online booking site gets clean reports from his scanner every week. He still suspects that someone who performed the checkout steps in an odd order could make the site misbehave.

Flaws of that kind come from application logic, and Wiz Red Agent is aimed at them. As Anthropic described it on May 21, 2026, Wiz Red Agent is an AI-powered attacker from Wiz that uses Claude Opus to reason like a human pentester (a penetration tester, who attacks systems to find their weaknesses) across production web applications and APIs.

It works in three ways: it analyzes the application's logic, it chains steps together, and it adapts to the server's real-time responses. According to Anthropic's article, this lets it surface the logic-driven flaws that traditional scanners miss.